**Claude Code message: sessions ended while this machine was offline**

This message appears in the terminal that is running `claude remote-control`:

```text
2 sessions ended while this machine was offline — the environment was cleaned up on the server and can't be resumed.
```

It tells you that the machine stayed offline long enough for the server to clean up the Remote Control environment that the machine was serving. The number at the start, 2 in this example, counts the sessions that ended. None of those sessions can be resumed.